**Requesting only the account data a question needs in Common Room**

Before asking Common Room for facts about a company, Claude has to know which Organization properties exist in the workspace at hand, and `commonroom_get_catalog` supplies that list. The actual data request follows through `commonroom_list_objects`, limited to the `properties` required by the question being answered. This catalog-then-list sequence is laid down in Step 3, "Fetch the Right Properties", of the `account-research` skill that ships in the Common Room plugin.